While writing an MCP client library, Yuki notices small periodic messages on an otherwise silent event stream. She plans to use them only to reset an "is the connection alive?" timer and to throw away their contents.

That would miss half of their purpose. In the MCP Events extension (SEP-3415, created 2026-10-05), these messages are heartbeats on a push stream (`events/stream`), and a heartbeat does two jobs. The first is liveness, showing that the stream is still up. The second is cursor advancement: the heartbeat carries the cursor, the opaque position used to resume after a disconnect, so it stays fresh through quiet periods. Yuki's library should handle both.

Only cursor advancement is specific to the Events extension. SEP-3415 notes that liveness may move to the core MCP protocol, which it leaves as an open question.